### Catching bad tool JSON at the moment it surfaces

Tool-input JSON that the Claude API's Python SDK cannot parse fails mid-stream, during event iteration, before code reaches the line that reads the final message. Error handling has to sit where that iteration happens. A manual streaming loop puts the whole stream inside the `try` block. Code using the beta tool runner with `stream=True` puts the loop over the runner inside it. In both designs the exception to catch is `ValueError`.

```python
try:
    for stream in runner:
        for event in stream:
            print(event.type)
except ValueError:
    restart_from_history()  # application-defined
```